After a merger, a university's research office has records in several places. Grant finances sit in Oracle, a lab system runs on PostgreSQL, and the newly joined institute keeps its numbers in Snowflake and BigQuery. Marta, the analyst asked to pull it all together, needs to know whether a Claude plugin deals with bringing data in from systems this different.

According to its Claude marketplace listing, the AWS Data Analytics plugin covers ingestion, meaning loading data in from another system. The listing names a group of JDBC databases, JDBC being Java Database Connectivity: Oracle, SQL Server, PostgreSQL, MySQL and RDS. Apart from that group, it names Amazon Redshift, Snowflake, BigQuery and DynamoDB.

Marta can match her systems one by one. Oracle and PostgreSQL appear among the JDBC databases, while Snowflake and BigQuery are named separately, so the listing includes all four of her systems.